**How do I kick off a cost basis run in TRES Finance? Can I limit it to a couple of assets?**

The tres-cost-basis skill in the TRES Finance plugin for Claude Code starts or restarts the calculation with this mutation, which returns `success`:

```graphql
mutation TriggerCostBasis($assetClassIds: [Int]) {
  triggerCostBasis(assetClassIds: $assetClassIds) {
    success
  }
}
```

Passing `assetClassIds: null`, or omitting it, recalculates everything. Passing an array of asset class IDs, such as `[42, 88]`, recalculates only those assets. One prerequisite applies: the skill requires that a cost basis strategy (for example FIFO or LIFO) be defined first, and if none is set the user must choose one before the calculation is triggered.